**I attached a file from another folder and @-mentioned it, but Claude says it can't read it. Would a looser permission mode help?**

Changing modes won't help if your administrator set `blockReadsOutsideWorkingDirectories` in Claude Desktop. Under that key, Claude's file tools refuse reads outside the working directories in every permission mode. The working directories are your Code session's folder plus any allowed roots from `allowedWorkspaceFolders`.

In a local session, the limit extends to files you attach or `@`-mention from outside those directories. Move the file into the session's folder or an allowed folder first, then point Claude to it. This behavior applies with Claude Desktop 1.46388.1 or later in sessions running Claude Code v2.1.257 or later.